**A nightly pass over stopped sessions**

Imagine that each night a process of your own collects the Claude Managed Agents (beta) sessions that terminated or went idle and goes through their events one session at a time. The nightly timing is just one possible schedule. This arrangement is an offline review job, a safeguard you operate yourself and one you may choose to skip.